**Q: Claude Tag ignores us in every group DM in one Slack workspace. We came from the earlier Claude in Slack app, if that matters.**

It does matter. Claude Tag doesn't respond in group DMs where the workspace's **Claude Tag version** is still **Legacy (disabled)**. That value can be set on the workspace's own page or inherited from your organization's **Slack** page, so the workspace can be on Legacy even if nobody chose it there directly.

To have Claude answer, open the workspace's page under **Claude's access > Channels** (`https://claude.ai/admin-settings/claude-tag?access=channels`), go to the **Advanced** tab, and set **Claude Tag version** to **New**. The change belongs on the workspace's page because a group DM has no scope of its own to configure.